**Code review: a scheduled deployment that is missing its first event**

A pull request adds a Claude Managed Agents scheduled deployment (beta), which starts agent sessions on a cron schedule. It uses the Python SDK, an existing `agent`, and a self-hosted `environment`:

```python
deployment = client.beta.deployments.create(
    name="Weekly compliance scan",
    agent=agent.id,
    environment_id=environment.id,
    schedule={
        "type": "cron",
        "expression": "0 20 * * 5",
        "timezone": "America/New_York",
    },
)
```

**Blocking: `initial_events` is absent.** A deployment needs one or more initial events to start each session's work. Either `user.message` or `user.define_outcome` qualifies. Add this argument to complete the call:

```python
initial_events=[
    {
        "type": "user.message",
        "content": [{"type": "text", "text": "Run the weekly compliance scan."}],
    },
],
```

Should the team move the definition into a deployment file for `ant apply`, that message would be written as the text below the frontmatter.

**Blocking: the planned repository resource.** The description says a follow-up will attach a GitHub repository. A `github_repository` resource works only with a cloud environment, and the same is true of `file`. Keeping that plan means switching environments.

**Comment: the planned memory store.** The author intends to add one through the Claude Console. A self-hosted deployment can take memory stores, but the Console form does not currently offer them for that environment type. Attach the store with the SDK or the API.

**Approved as written:** `name`, `agent`, `environment_id` and `schedule`.